Side by side on a screen share, a translation agency's status widget shows a control as failing while the Security posture page shows the same control as Passed. The widget calls the Security posture endpoint of Claude Platform's Compliance API, and the mismatch is expected in one case. When an automatic control's check fails and a Completed attestation (a sign-off with the value `completed`) is in effect, the response returns `status` `failed`, even where the check alone gives `review`, with `rating` `failed` and a `null` `attestation`. The page displays Passed.

A hidden attestation can also push a result down. A Failed (`control_failed`) attestation in effect makes a manual control, or an automatic control whose check passes, come back as:

```json
{"status": "failed", "rating": "failed", "attestation": null}
```

Because neither attestation appears in the response, the widget's owner can consult the Activity Feed, which records both kinds.